# How to configure what teachers work with in a Claude for Teachers organization

This procedure is for an administrator of a school or district organization under Claude for Teachers, the plan that is free for verified US K-12 educators through July 30, 2028. The organization is a Claude Enterprise organization, and each task below is done in **Organization settings**. The order is a suggestion.

1. **Select connectors.** Decide which connectors teachers should be able to reach and turn those on. This needs a deliberate choice, because none is enabled by default. The offering includes the Learning Commons connector, which provides state standards, underlying learning components and progressions, and high-quality curricula, so consider it when you make your list.

2. **Pick a default model.** Administrators can set a default model for the organization. This is a separate control from roles, which determine the models that an individual teacher is allowed to use.

3. **Write organization-wide instructions.** Organization settings lets you set instructions at the level of the whole organization, which suits guidance intended for all staff.

4. **Track usage.** Once teachers are working in Claude, return to Organization settings to follow usage. Staff in a school or district organization get the same usage allowance as an individual Claude for Teachers account, at no cost.

Staff receive the full Enterprise product: Claude on web, desktop, and mobile, plus Claude Code, Cowork, and Claude Design, along with the K-12 teaching plugin. Admins choose which features, models, and connectors are enabled. Plan these choices for educators only, since student accounts are not part of Claude for Teachers.